The self-hosted Claude Managed Agents server is run by you, and Anthropic has no remote access to it or to its log. Connections come in from two sources: your applications, and your workers, the programs that take work from the server and run the agent's shell and file tools in sandboxes. The direction is one-way for workers, since the server never opens a connection to a worker.